Athena Intelligence CEO Brendon Geils said in Anthropic's case study that "Claude reliably executes complex, detailed, multi-page instructions where other models drift or generate false information." He called this "the difference between an AI that demos well and one that operates in production." The Athena team added that Claude kept consistent quality across workflows with dozens of decision points and hundreds of pages of context, while competitors degraded as complexity increased. These remarks named no model version; Athena was then using Claude Sonnet 4.5 and Opus 4.6, and had added Sonnet 4.6.